A bookkeeper for a house-painting crew often needs to pull up one particular record, such as a bill or a price estimate, while reconciling the month. He asks which kinds of records Claude could fetch from the crew's Jobber account. The Jobber plugin, listed in the Claude marketplace, shows seven tools whose names begin with get:

```
get_client
get_invoice
get_job
get_property
get_quote
get_request
get_visit
```

The record types named are client, invoice, job, property, quote, request, and visit. For the bookkeeper's bill, the matching name is `get_invoice`, and for the estimate it is `get_quote`. These seven get tools belong to a set of 20 tools on the Jobber listing, alongside create, search, and update tools.